**Acceptance criteria: refusal handling in a recipe platform built on the Claude API**

Our product has a live cooking assistant and a nightly job that writes recipe summaries in batches. This ticket is done when both recover from refused requests through fallback, meaning that another model handles what the first model refused. Each group of criteria follows a Claude Platform example.

**Live assistant (from "Streaming a response with server-side fallback")**

With server-side fallback, another model takes over the response on the server.

- [ ] Text appears while it streams. Server-side fallback works with streamed responses, so the interface does not hold text back in case a takeover occurs mid-response.
- [ ] The transcript marks the point where the other model takes over.
- [ ] The application identifies the model that answered and stores it with the reply.

**Nightly summaries (from "Retrying refused batch requests")**

- [ ] After the first batch returns results, the job finds the refused requests among them.
- [ ] The job sends those refused requests to a different model in a second batch.

**Rejected credit token (from "Recovering from a rejected fallback credit retry")**

This group applies wherever we send a fallback credit retry, which is a retry that uses a credit token.

- [ ] When the Claude API rejects the token, the code steps down to a simpler retry, and then to simpler ones, instead of giving up at once.
- [ ] No server tool (a tool that runs on the server) runs twice during those retries.

Reviewers should tick a box only after watching the behavior in a test run.